**`client.messages.stream()` and `stream.text_stream`**

`client.messages.stream()` is the method for streaming a Claude response with the `anthropic` Python library. After calling it, the application iterates over the stream's `stream.text_stream` attribute to read the response text as it streams. The evaluation data in the Claude Cookbook guide "Retrieval augmented generation" (July 2, 2024) named both the method and the attribute. The iteration step looks like this:

```python
# stream comes from client.messages.stream()
for text in stream.text_stream:
    print(text)
```